With a demo approaching, a developer at a cycling-route startup has an unpacked agent server, an empty configuration and no client code. He has been describing the server to Claude from memory, a few lines at a time.

For self-hosted Claude Managed Agents there is a direct route: have Claude read `operator-guide.md`, the operator guide included in each release's archive and written for that version. With the file read, Claude can help with three tasks:

- configuring your server;
- running your server;
- writing code that connects to your server.

All three are on his list. He gives Claude the file from the release that he unpacked, then asks for help with the configuration, with starting the server, and with the code that lets the route planner reach it. Running and securing the server, its database and the sandboxes remain his team's responsibility.